Each morning, a platform operations engineer wants to know whether the copy of a list his system holds is still the latest, without fetching every past edition.

His company's platform has been approved by Anthropic to call List Eligibility Lists in the Claude API beta. That approval is required: only platforms that Anthropic has approved for this can call the endpoint.

```
GET /v1/user_profiles/eligibility_lists
```

The endpoint lists the versions of the eligibility list that `policy` names, newest first. Because the newest version comes first, a single result answers his question. He names the list with `policy`, sends `limit=1`, and compares the returned `id` with the `id` of the version he already holds. A different `id` tells him that the newest version has changed from his copy, and a matching `id` tells him that it has not.